**Customer has Enterprise Frontier Safeguards through us and is leaving ZDR. What happens to their profile?**

*We build on the Claude API. This account keeps Enterprise Frontier Safeguards but won't get zero data retention anymore, and I was about to null out the attestation.*

Leave it in place. You end zero data retention (ZDR) for an end customer by no longer sending their requests with ZDR, and that change happens in how you send traffic.

The `efs_edc_20261119` mark in the user profile's `policy_attestations` is a separate question. It comes off only when the end customer doesn't also have Enterprise Frontier Safeguards through you. Yours does, so the mark stays. For an account without it, stop the ZDR requests first, then set the key to `null` using the `platform-efs-attestation-2026-11-05` beta.